**A chance to look before the answers go out**

Mei builds an assistant for an event planning team. To save clicks, her form sends its contents the moment the last field is filled, and one planner's mistyped phone number went out before she could fix it. The app also shows every server's question in the same neutral style, however odd the question is.

These forms come from elicitation, the Model Context Protocol (MCP) feature that lets servers request information from users mid-request. Protocol version `2026-07-28` describes two privacy behaviors for clients: they let users review form data before sending it, and they warn about suspicious requests.

Mei replaces the auto-send with a review step that shows the entered values and waits for the user to submit. She also adds a warning for suspicious requests. A form asking for a password is one that she flags, since servers must not request passwords through form mode.